**Q: Did Project Glasswing's June 2026 expansion only add a handful of organizations in one country?**

No, it was much larger and international. In an article dated June 2, 2026, titled "Expanding Project Glasswing," Anthropic announced that it was extending the project to approximately 150 new organizations in more than fifteen countries. The count of 150 is approximate and refers to the newly added organizations. The announcement came shortly after "Project Glasswing: An initial update," dated May 22, 2026, an early report on what Anthropic had learned from the project, during which it used Claude to find vulnerabilities.